**Keeping depth and room to adjust in a multi-company Claude analysis**

An analyst working through many companies with Claude usually wants every company examined thoroughly and wants the freedom to change criteria once early results arrive. Both goals are met by pausing between groups: read what Claude found for the first set, revise the criteria if the findings call for it, and only then send the next set. That way of working is analysis in small batches.